`MaxIterations` is the setting that bounds the tool use loop in the Go SDK's beta tool runner (`BetaToolRunner`) for the Claude API. Keep it set. This applies when tool handlers deny calls through an approval gate, a check that returns an error before the work starts: the denial goes back to Claude as an error `tool_result`, and `MaxIterations` remains the limit on the loop.